**Q: Teaching devs Claude Code. What order: hooks, Skills, CLAUDE.md, MCPs?**

Start earlier than any of those. Anthropic's Claude Code curriculum begins with clarifying the goal, stating what you want before Claude starts running, and then moves through three durability levels based on how long a feature shapes your work.

| Level | Features | Teaching approach |
|---|---|---|
| Basic | Prompt clarity, file references, model selection | One clear goal, one agentic run, then review |
| Middle | Skills, slash commands, MCPs | Shape a repeatable capability |
| Lasting | CLAUDE.md, hooks, subagents | Shape every session in the repo |

From your list, Skills and MCPs come before CLAUDE.md and hooks. Adapt the features to what your developers actually use.